**A longer list doesn't absorb an overload**

Adding extra backup models won't help a refused Claude API request when the first backup is overloaded or has hit its rate limit. The retry ends right there: the caller receives the refusal of the model that declined, and neither a 429 nor a 529 from the busy backup is returned. Retry logic keyed only to those status codes therefore won't fire. This is how server-side fallback (beta) treats the later entries of the `fallbacks` field.